Every request from a car-rental counter assistant on the Claude API carries the full branch handbook. Moving it behind a lookup tool shrinks the prompt prefix sharply, and the team is ready to book the saving.

A smaller prefix is not automatically a cheaper task. Once context is deferred, the model may spend extra discovery turns fetching rules it used to read inline, and those turns are billed. On the workload in Anthropic's cookbook, wrapping the manual in a tool matched the cost of the configuration with explicit cache breakpoints and lost accuracy.

The team should run its eval on both versions and compare cost per completed task alongside quality. Keeping the handbook inline makes sense if most calls consult most of it, since a document in the cached prefix is cheap, or if the eval shows misses on cases that hinge on rules the model now has to find.